**Q: Our lab cluster already has pip and conda pointed at an internal mirror. If I connect the cluster to Claude Science, which mirror does Claude install from, and where do credentials go?**

Claude uses what the machine already names. On a server, lab machine, or cluster connected to Claude Science, Claude installs packages from the HTTPS mirror named in that machine's `PIP_INDEX_URL`, `pip.conf`, or `.condarc`.

If the mirror needs a login, add it to `.netrc` in your home folder on that machine. This is a different file from `.claude-science/conda/.netrc`, which holds a mirror login on your own computer.

For machines connected with remote control, packages may still come from public sites, for example if the machine's own mirror isn't reachable when Claude Science starts.